**Back from a long weekend, with one run instead of three**

Mei, a warehouse planner, shut her computer down for three days. Claude normally drafts her stock overview daily, so she expected three overviews on her return and found one.

This is how scheduled tasks (prompts saved with a schedule) catch up in Claude Desktop on third-party (3P). A task that misses its scheduled time runs once after the device wakes or the app opens. When it missed several times, it runs for the latest one only, and the task's **History** shows the earlier ones as a single **Skipped** entry.

Catching up has an age limit. A recurring task doesn't run for a missed time that is more than seven days old, and that time isn't listed at all. After a two-week absence, Mei won't find the oldest missed times in **History**.